Scrolling through the prompt of a Claude-powered grant-eligibility screener, a nonprofit's developer wants to know which phrases deserve suspicion first. The prompt holds dozens of habits collected over two years, and testing all of them would take too many eval runs.

Two phrases belong at the top of the list. In measured evals of Claude apps, the most expensive instructions were:

- "Verify twice": +48% per-case cost
- "Be maximally thorough": +39% per-case cost

Together the pair cost roughly twice as much as all other measured cost-adding patterns combined. Both are action-triggering instructions, meaning wording that makes Claude do additional work on each case.

The developer should search the prompt for these phrases and for close paraphrases, then test a removal against the screener's quality eval, one change per round. The percentages come from representative benchmark evals, so the screener's own numbers may differ.